**Checking repeatedly for new compliance review notices**

A job that looks for new notices from Anthropic keeps one saved timestamp: the largest `created_at` (the time Anthropic sent a notice) seen so far. Each run asks for notices at or after that time, goes through all pages, and compares notices by `id` with those already read. The saved timestamp is updated once the final page is done, not partway through. In the Claude API's beta Compliance API, the timestamp is sent as the `created_at[gte]` query parameter of List Review Notices, `GET /v1/compliance/review/notices`.